On a train with patchy signal, a freelance developer named Oksana notices that her writing assistant freezes after the connection drops. When she interrupts a reply herself, it recovers without trouble. The app uses the TypeScript Claude Agent SDK with `includePartialMessages: true` and unlocks the input box only after a `message_delta` event.

The difference comes from how cut-off streams behave. `message_delta`, the event that normally precedes `message_stop` at the end of a message, arrives when you interrupt the turn. After a dropped connection or a fallback to a non-streaming request, it can be missing, so code shouldn't wait for one on a cut message.

She can key on `message_stop`, which a cut stream still delivers from Claude Code v2.1.290 (TypeScript Agent SDK v0.3.290):

```typescript
if (message.type === "stream_event" && message.event.type === "message_stop") {
  replyInProgress = false;
}
```